**How do I wipe a Claude Tag Bundle's description without resending its name and instructions?**

Use the Update Bundle endpoint in Anthropic's beta organization API and send only the field you want cleared. Update Bundle changes a Bundle's name, description or instructions, and it is a partial update: any field left out of the request stays unchanged. To clear `description` or `instructions`, send null or an empty string for it.

```
POST /v1/organizations/claude_tag/bundles/{bundle_id}

{"description": null}
```

This request clears the description and leaves the name and instructions as they were. Omitting a field and sending null are therefore different actions: the first keeps the value and the second removes it.